Connecting a Slack workspace to Claude Tag, the feature where Claude answers mentions in Slack, is done in claude.ai, as are some other tasks. Other needs call for automation. An administrator may want Claude enabled only in approved channels, configuration stored in version control, Terraform in charge of the setup, an audit of current settings, or a script that hands a channel its tools. For a Claude Enterprise organization, each of those is a reason to use the beta Claude Tag API.